**Q: On a Managed Agents session set up with a coordinator, where do I see which agents it's able to spin up?**

Read the `agents` array of the `BetaManagedAgentsSessionMultiagentCoordinator` object, which the beta Sessions API returns with `type: "coordinator"`. The array holds the full `agent` definitions that the coordinator may spawn as session threads. Each entry is either a `BetaManagedAgentsSessionThreadAgent`, the resolved agent definition for a single `session_thread`, or a `BetaManagedAgentsAdvisor`, a model that the session's primary thread may consult mid-turn.

A coordinator whose array contains one advisor entry has this shape, with a placeholder for the model id:

```json
{
  "type": "coordinator",
  "agents": [{ "type": "advisor", "model": "<advisor model id>" }]
}
```